**How to test a fallback credit header setting before deployment (Python)**

Fallback credit, a Messages API beta that makes retrying a refused request on another model cheaper, is switched on by a beta header. The accepted values vary with the cloud platform, so a small test can catch a mismatched configuration. The platform keys below are this project's own labels.

1. Encode the two header families and what each platform lists.

```python
CREDIT = {"fallback-credit-2026-07-01", "fallback-credit-2026-06-01"}
SERVER_SIDE = {"server-side-fallback-2026-07-01", "server-side-fallback-2026-06-01"}

LISTED = {
    "claude_api": CREDIT | SERVER_SIDE,
    "claude_platform_on_aws": CREDIT | SERVER_SIDE,
    "google_cloud_anthropic_managed": CREDIT | SERVER_SIDE,
    "microsoft_foundry": CREDIT | SERVER_SIDE,
    "bedrock": CREDIT,
    "bedrock_runtime": CREDIT,
    "google_cloud_google_managed": CREDIT,
}

def header_is_listed(platform, header):
    return header in LISTED[platform]
```

2. Assert the rules that the deployment relies on.

```python
def test_july_credit_header_is_portable():
    assert all("fallback-credit-2026-07-01" in h for h in LISTED.values())

def test_bedrock_runtime_has_no_server_side_option():
    assert not header_is_listed("bedrock_runtime", "server-side-fallback-2026-07-01")
```

3. Call `header_is_listed` on every environment's configured platform and header.

The first test records that `fallback-credit-2026-07-01` works as a shared default: the Claude API, Claude Platform on AWS, Microsoft Foundry, Amazon Bedrock, Amazon Bedrock (bedrock-runtime) and both Claude Models on Google Cloud offerings all list it. The second guards the narrower group. Amazon Bedrock, Amazon Bedrock (bedrock-runtime) and Claude Models on Google Cloud (Google managed) have two choices only, both starting with `fallback-credit-`. The server-side fallback headers meet the requirement on the other four entries and are not listed beyond them.

These tests cover the header alone. Model support also differs by platform and needs its own check. After a live retry, `usage.fallback_credit` with the status type `redeemed` confirms that the credit applied.